**`provider_config` for AWS-backed External Storage**

`provider_config` is a nested object on an External Storage record returned by the Claude API's beta List External Storage endpoint (`GET /v1/organizations/external_storage`). In the example response the storage is backed by AWS, so the object has `type` set to `"aws"` along with three more fields: `account_id`, `bucket_name` and `region`. All four values are strings.

```json
"provider_config": {
  "account_id": "111122223333",
  "bucket_name": "acme-safety-retention",
  "region": "us-east-1",
  "type": "aws"
}
```